A tutoring company runs its lessons over Zoom, and its operations lead wants her system to learn that a lesson has begun or a student has left at the moment it happens. A webhook does this: Zoom sends a notification to an endpoint on her server when a subscribed event occurs. The partner-built Zoom plugin in Anthropic's knowledge-work-plugins GitHub repository covers the setup in the subscriptions reference of its webhooks skill, which explains how to configure event subscriptions for real-time notifications.

That reference names four uses. The first is hers: real-time meeting tracking, covering meetings started, meetings ended and participant changes. The others are automated recording processing pipelines, user lifecycle management, and skill chaining, which means combining REST API calls with event-driven workflows.